**Q: I'm new to Zoom integrations and want my tool to add people, change their details and remove them later. Which permission is that?**

Zoom names these permissions OAuth scopes, and among the classic scopes the user-management operations appear under `user:write`. The Zoom plugin for Claude in anthropics/knowledge-work-plugins describes it as "View and manage your user information". Its associated APIs include:

- Create users, Update a user and Delete a user
- Update user status and Update user settings
- Update a user's email and Update a user's password
- Update a user's presence status
- Bulk update features for users
- Revoke a user's SSO token

A related classic scope, `user:write:admin` ("View users information and manage users"), lists the same set of APIs.